**Question:** A colleague says EFS workspaces block batches outright. Another says they run fine. Who's right?

**Answer:** Each is describing a different kind of organization. On Claude Platform, how a workspace with Enterprise Frontier Safeguards (EFS) treats batches depends on whether the organization has Legacy Zero Data Retention (ZDR).

- **With Legacy ZDR:** the EFS workspace refuses new batches.
- **Without Legacy ZDR:** batches are not refused, but Anthropic keeps their prompts and responses outside your bucket.

Your second colleague may be missing that caveat. Even though you attached your own bucket to the EFS workspace, batch prompts and responses are stored somewhere else. Find out whether your organization has Legacy ZDR before you route batch work to that workspace.